Cancelled meetings and new accounts with no data are edge cases that can come up while a weekly briefing on external calls is being built. Guidance on handling them sits in one file, together with prioritization logic and guidelines on how to structure briefings. That file is `references/briefing-guide.md`, which accompanies the weekly-prep-brief skill of the partner-built Common Room plugin in anthropics/knowledge-work-plugins.